Marek, a front-end developer, set a starting mode in his project's `.claude/settings.json`. It works in his terminal, but chats he begins from the Claude Code extension in VS Code ignore it. His teammate has a different puzzle: her `dontAsk` choice is ignored in cloud sessions.

Both are running into limits on `permissions.defaultMode`, the Claude Code setting that picks the permission mode for new sessions. For conversations the VS Code extension starts, Claude Code reads the key only from user, managed, and `--settings` values. Marek moves it to his user file, `~/.claude/settings.json`:

```json
{
  "permissions": {
    "defaultMode": "acceptEdits"
  }
}
```

Cloud sessions restrict the values. There, Claude Code honors only `acceptEdits`, `plan`, `default`, and `auto` from this key, so `dontAsk` and `bypassPermissions` aren't applied. His teammate needs one of those four for cloud work.